**`sandbox.autoAllowBashIfSandboxed` and `permissions.ask`**

`sandbox.autoAllowBashIfSandboxed` can weaken a `permissions.ask` rule set in the JSON on the Enterprise Admin Console's **Claude Code** page. If a developer sets the key to `true`, a `Bash` rule with no pattern, such as `Bash` or `Bash(*)`, stops asking for sandboxed commands. Setting the key to `false` in the console's JSON keeps the rule asking:

```json
{
  "permissions": { "ask": ["Bash"] },
  "sandbox": { "autoAllowBashIfSandboxed": false }
}
```